Every customer whose session ends gets an apology and a coupon from a custom framing shop's ordering assistant. After staff archived a month of finished orders, coupons went to people who had no problem at all.

The trigger was `session.status_terminated`, which in Claude Managed Agents (beta) has two causes: an unrecoverable error, or the session being archived. The event alone doesn't prove a failure, so the shop should exclude sessions it archived itself before sending anything.

The same caution applies to `session.thread_status_terminated`, which means a session thread accepts no further input. A thread can terminate because it was archived or because it hit an unrecoverable error. An advisor thread also terminates when its consultation ends, which is a normal finish.